Two URLs are easy to mix up when Claude API traffic needs both a different destination and an intermediary. In the Anthropic Python SDK, the intermediary's address is nested one level down, inside the HTTP client object, whereas the destination is set directly on the API client. The nested one is the `proxy` argument of `DefaultHttpxClient`; the outer one is the `base_url` argument of `Anthropic`. Both classes are imported from `anthropic`.

```python
from anthropic import Anthropic, DefaultHttpxClient

http_client = DefaultHttpxClient(proxy="http://my.test.proxy.example.com")
client = Anthropic(base_url="http://my.test.server.example.com:8083", http_client=http_client)
```